A reviewer of a Privacy Impact Assessment needs to know which citations to check first, and the answer in Anthropic's claude-for-legal privacy-legal plugin is those marked `verify`, which it says carry higher fabrication risk. Two tags have that word: `[web search — verify]` for web results and `[model knowledge — verify]` for authority recalled from training data. Others include `[user provided]` for citations the user supplied, and `[Westlaw]`, `[regulator site]` or the MCP tool name for retrievals from a legal research connector. Tagging each citation, and never stripping or collapsing tags, is required by the pia-generation skill.